**I found the method for sending a task to a Managed Agents session. Where's the separate one for submitting tool results?**

There's one call for both. In Claude Managed Agents (beta), `client.beta.sessions.events.send` takes the session ID and a list of events, written `events=[...]` in Python and `{ events: [...] }` in TypeScript. The event's `type` sets its purpose: `user.message` for the task, `user.custom_tool_result` for a tool answer. Each has `content` as a list of blocks such as `{"type": "text", "text": ...}`. A tool answer in Python looks like this:

```python
client.beta.sessions.events.send(
    session.id,
    events=[{
        "type": "user.custom_tool_result",
        "custom_tool_use_id": event.id,
        "content": [{"type": "text", "text": result}],
    }],
)
```

Here `event` is the `agent.custom_tool_use` you're answering, and `result` is the tool's text output.